**My request is identical every turn, but it references a file by URL. Can thinking blocks still fail if someone updates that file?**

They can. Claude models with preserved thinking, such as Claude Opus 5.6, run a prefix check on the content before each thinking block you send back. Normally it compares what you sent, but there are two exceptions where it compares what the API fetched.

One is a file sent by URL, so an unchanged URL that now serves different content counts as changed. The other, on the Claude API, is an MCP server's tool list. If you use the MCP connector, pin each server's tool list in addition to keeping your own requests append-only.